`client.Beta.Organization.ClaudeTag.Bundles` is the beta service for ClaudeTag bundles in the Anthropic Go SDK. Its methods are `New`, `Get`, `Update` and `List`; there is no `Delete`. `New` calls POST /v1/organizations/claude_tag/bundles and returns `*anthropic.BetaClaudeTagBundle`. `List` calls GET on the same path and returns the cursor-paginated `*pagination.PageCursor[anthropic.BetaClaudeTagBundle]`.

```go
client.Beta.Organization.ClaudeTag.Bundles.New(ctx context.Context, params anthropic.BetaOrganizationClaudeTagBundleNewParams) (*anthropic.BetaClaudeTagBundle, error)

client.Beta.Organization.ClaudeTag.Bundles.List(ctx context.Context, params anthropic.BetaOrganizationClaudeTagBundleListParams) (*pagination.PageCursor[anthropic.BetaClaudeTagBundle], error)
```